Marguerite administers software for a publishing house and has been asked by editors to let Claude send email for them. Before acting, she wants to see where the abilities that change things are listed and which one sends mail.

The settings of Claude's Microsoft 365 connector list a group called "Write/delete tools". That group includes the tool `outlook_send_mail`. Write tools are the ones that let Claude act in Microsoft 365 rather than only read and search; with them turned on, Claude can draft, send and organize email, among other actions. They are for Team and Enterprise accounts. The editors can use them only after two approvals: a Microsoft Entra administrator consents to the updated permission set, and an admin turns the tools on for the organization.